**Q: I'm new to this. Uploading is just the model filling in a form field, so can I switch it on in the Anthropic TypeScript SDK browser toolset and move on?**

It deserves more care than that. The `file_upload` member tool of `browser_toolset_20260801` lets the page the model is browsing read files from the browser host, and a page can try to steer the model into handing files over.

You have two safe choices. Pass a `filePolicy`, the check the SDK runs on `file_upload` before the call reaches your driver, or leave `file_upload` off. It is off by default when `configs` is unset, and without a `filePolicy` uploads are refused. The SDK ships one policy, `BetaNodeFilePolicy`. Note also that `file_upload` cannot be enabled without a `confirm` approval function.